**Worked example: following a Claude research task from a phone**

Priya has the unified Claude experience, in which chat and Claude Cowork share one conversation. She wants a comparison of project management tools for small teams but has to leave her desk.

**At her laptop.** On the web, she types `/deep-research` in the message box to use Research and describes the comparison. Clicking the **+** button below the message box and choosing **Research** would also have worked.

**On the train.** She opens Claude Mobile on her iPhone. A task started on web or desktop also shows up in the iOS and Android apps, so she checks its progress there. Claude has asked which team size she means, and she answers from the phone. She then redirects the work toward tools for teams of under ten people, since Claude can be stopped or redirected while it works.

**A second task.** Priya starts a new task from the phone, and Claude keeps working on it in the cloud. This one sends a message on her behalf through a connected app, so she first looks at **Permission mode**, which controls when Claude asks before acting. She taps **+** and then **Permission**, an item that may be under **More**. The mobile apps label the modes **Automatically approve** and **Manually approve**, as Cowork and admin settings do. They are the Auto and Manual modes, which she would change on web or desktop by clicking **Manual** or **Auto** at the bottom of the message box.

She picks **Manually approve** and stays with the task. Work with real consequences, such as sending messages or changing important files, calls for watching the task and reviewing what Claude does.